The same clause can be read one way in one contract and another way in the next. Anthropic's corporate-legal plugin calls this inconsistent interpretation across documents the failure mode of every tabular review tool. Its remedy is a column-by-column reading of the entire table, done after parallel sub-agents have each produced the row for a single document. That reading is Step 4, named "Normalize", in the plugin's `/tabular-review` skill, which is published in the anthropics/claude-for-legal repository on GitHub.